**Giving Claude external tools through a Claude Code plugin**

A plugin author who wants Claude to use tools from an external system adds an MCP server to the plugin. Suppose the plugin `my-plugin` contains a script, `server.js`, that should run locally as a server called `db`. Users will see it in `/mcp` under the name `plugin:my-plugin:db`. The declaration that produces this points at the script with `${CLAUDE_PLUGIN_ROOT}`:

```json
{
  "mcpServers": {
    "db": {
      "command": "node",
      "args": ["${CLAUDE_PLUGIN_ROOT}/server.js"]
    }
  }
}
```

Claude Code reads this `mcpServers` object from a file at the plugin root named `.mcp.json`.